**Questions and answers: "Giving Claude Code Eyes"**

*Which Code with Claude session mentions a council of Claude Code instances?*
That is the session called "Giving Claude Code Eyes: Building a Local Video Intelligence Pipeline." Its description on claude.com includes the line "Council of Claude Code instances working together."

*What does "council" refer to in that description?*
The word names a group of Claude Code instances that work with one another, as opposed to a single instance working alone.

*What is Claude Code being extended to do?*
The session is described as covering how to extend Claude Code's capabilities so that it can be used to create documentation and marketing assets.

*How do the title and the description differ?*
Each supplies something that the other lacks. The title names the thing being built, a local video intelligence pipeline, and uses the image of giving Claude Code eyes. The two-sentence description does not mention video. It names the intended products, which are marketing assets and documentation, and the working arrangement, which is the council of cooperating instances.